A restaurant takes reservations through a messaging bot. To recognize regulars, the developer has the bot send each diner a link containing a personal token. The linked page starts a Claude login, and the diner pastes the resulting code back into the chat.

Sign in with Claude (beta) forbids each part of that plan. An app waiting for a sign-in must never let anyone paste in the callback's URL or a code from the callback. Sign-ins must not start where the callback can't reach the device that started them, and a chatbot is such a place. They also must not start on a page that identifies a chatbot's or app's user from something a person can forward, such as a token in the page's URL or a code from the chatbot or app. These rules apply whether the app starts the sign-in directly or opens the developer's own login page.